Some events in a streamed Claude API response repeat many times, such as the update sent for each token or chunk of content. Two of them do not repeat. The first is sent once at the beginning and carries metadata about the message; its type is `message_start`. The second is sent once at the end to mark the message as complete; its type is `message_stop`. A proxy that writes one log line when a reply opens and one when it finishes can attach those lines to these two event types.